**Swapping tools between agent phases**

Consider an agent that plans with one set of tools and then regenerates its tool definitions before the build phase of the same conversation. A later request may come back from the Claude API with a 400 error. The cause, on Claude models with preserved thinking, is invalidation: once the tools are rebuilt, none of the thinking blocks after that change remain valid. Going back to modify an earlier message has the same effect on every thinking block that follows the edit.